A `--hold-idle-file` hold on a Claude Code self-hosted runner (v2.1.311 or later; public beta on Team and Enterprise plans) stays active only while the file is touched from the host, by the directory's owner, more often than every three minutes. The first `touch` creates the file. This line in `root`'s crontab does it once a minute while a process named `nightly-build` runs:

```text
* * * * * pgrep -x nightly-build > /dev/null && touch /var/lib/claude-hold/hold-idle
```

The check has to stop matching when the processes finish. Otherwise every idle session on that runner stays held until the `--max-hold-min` cap.